**Got the go-ahead from Anthropic's account team. A bare `terraform destroy` now?**

Use a targeted one. Once the team confirms that Anthropic has stopped using your Enterprise Frontier Safeguards (EFS, in beta) bucket on Google Cloud, remove only Anthropic's grants. Target the five IAM member resources from the setup file, and replace these example values with those of your last apply:

```bash
terraform destroy \
  -target=google_storage_bucket_iam_member.object \
  -target=google_storage_bucket_iam_member.list \
  -target=google_storage_bucket_iam_member.bucket \
  -target=google_storage_bucket_iam_member.review_object \
  -target=google_storage_bucket_iam_member.review_bucket \
  -var "project_id=acme-claude-storage" \
  -var "project_number=123456789012" \
  -var "organization_id=8a3f2c1e-5b7d-4e9a-a1c6-2f4e8d0b7c35" \
  -var "bucket_name=acme-claude-retention" \
  -var "region=us-east5"
```

Read the plan before approving. It must add nothing, change nothing, and destroy only `google_storage_bucket_iam_member` resources. Make sure no pipeline still applies the setup file, because a `terraform apply` creates the grants again.